**File links and Open file in a stopped cloud session**

File links in the chat and the Open file action in the Changes pane gained a new ability in Claude Code on the web with version 2.1.334, released December 1, 2026. Used in a cloud session that wasn't running, either one could start the session and then open the requested file.